**Q: Where does tau2-bench save its output, and how do I pull out the reward?**

Raw results are written to `data/simulations/<timestamp>_.../results.json`, and `tau2 view` lets you browse them interactively. Inside the file, each entry of the `simulations` list holds its reward at `reward_info.reward` and may hold a `termination_reason`.

The τ-bench setup guide of Anthropic's "Picking the Right Model" workshop supplies a one-shot command that finds the newest results file and prints those fields for its first simulation:

```bash
python3 -c "import json,glob; p=sorted(glob.glob('data/simulations/*/results.json'))[-1]; d=json.load(open(p)); s=d['simulations'][0]; print('file:', p); print('reward:', s['reward_info']['reward']); print('termination:', s.get('termination_reason'))"
```

Run it after the `tau2 run` process has exited, since `simulations` stays empty until the run finishes.